**Load the client assertion once at startup?**

*Long-running Python refresher for Linked billing. I read the JWT at boot and keep it in a global.*

Move the read into the refresh path. The client assertion is the JWT from your identity provider that authenticates your app to `auth.claude.com`, and in the Claude Platform OAuth beta you read it again from its file for every refresh of a customer's tokens. Leave `scope` out of the request too.

```python
def client_assertion() -> str:
    return Path(os.environ["CLIENT_ASSERTION_FILE"]).read_text().strip()

request = {
    "grant_type": "refresh_token",
    "refresh_token": tokens.refresh_token,
    "client_id": CLIENT_ID,
    "client_assertion_type": "urn:ietf:params:oauth:client-assertion-type:jwt-bearer",
    "client_assertion": client_assertion(),
}
```

Because `client_assertion()` is called while the request is built, each refresh gets the file's current contents.